**Telling apart failures when editing a Claude Tag Bundle**

A status code alone may not identify why an edit to a Claude Tag Bundle, one of Claude's named sets of access in Slack, failed. Five codes come with 403: `remote_sessions_not_enabled`, `organization_level_scoped_api_key_required`, `compliance_configuration_restricted`, `claude_tag_writes_not_enabled` and `api_key_scope_missing`. Four come with 400: `cmek_operation_unsupported`, `cmek_not_ruled_out`, `bundle_on_call` and `bundle_attachment_not_supported`. One, `slack_channel_set_up_settings_conflict`, comes with 409. The Claude API's beta Update Bundle endpoint reports each as the value of `error.details.error_code`, and general HTTP errors remain possible too.